Before committing his team's next sprint, Daniel, an engineering manager, wants working SDK code that shows a server pushing updates and a client handling them. He asks who is writing it and when it should appear.

The MCP Tasks and Events Working Group tracks this as its work item for a reference implementation in Tier-1 SDKs. Reference implementations, in the group's scope, are SDK components that demonstrate server-initiated notifications and client-side callback handling. The target date given for the item is "End April." Its status column holds no value, and the champion is TBD, so nobody has been named to drive it yet. Daniel can note End April as the stated target while recording that the item has neither an owner nor a reported status, and he can raise the question at the group's weekly working session.